**Q: How many peers does the S&P Global earnings preview compare against, and where does the list come from?**

The earnings-preview-single skill in the S&P Global plugin (anthropics/financial-services repository) compares the company with five to seven peers. In Phase 3, Competitor Analysis, it tells Claude to call `get_competitors_from_identifiers` with `competitor_source="all"`. From the results, Claude selects the top 5-7 most relevant public competitors. Those selected competitors, together with the subject company, are the set for which Phase 3 then gathers prices, diluted EPS, market cap and consensus EPS estimates.